**Q: If I enter base rates for a model in Claude Code's `modelPricing`, I assume it still adds the fast-mode surcharge on top, like it would for list price?**

It doesn't. A row under `overrides` in the managed `modelPricing` setting is used exactly as you wrote it. Claude Code adds neither the fast-mode surcharge nor the US-only-inference rate to those numbers.

What does change a row's figures is `multiplier`, the other field of `modelPricing`. When both are set, Claude Code applies the multiplier on top of the row's rates. For example, with `"multiplier": 0.85` and a row for `claude-sonnet-4-6`, every reported figure drops by 15%, the Sonnet 4.6 row included. The setting requires Claude Code v2.1.242 or later.